Workspace Billing is the Claude Platform workspace role that cannot be assigned manually. A member inherits it by holding the organization `billing` role. The roles that can be assigned in a workspace to organization users and developers are the other four: Workspace Admin, Workspace Developer, Workspace Limited Developer and Workspace User. A workspace is a division of an organization's API usage with its own members, keys and limits.